**The built-in GitHub connector and the proxy**

The built-in GitHub connector in Claude Desktop on 3P calls GitHub through the app proxy (the pinned `egressProxyUrl` or `egressProxyPacUrl` if set, otherwise the OS proxy settings). The proxy is resolved for the host serving the GitHub API: `api.github.com`, `api.<tenant>.ghe.com` for a tenant on `ghe.com`, or your GitHub Enterprise Server instance's own host. Resolution happens when the app starts the connector's server, such as at launch or after a sign-in. If the answer names only SOCKS proxies, the server connects directly.